Yuki started a terminal login to a remote Model Context Protocol (MCP) server, abandoned it, and started another. She then finished signing in from the leftover first browser tab. The page told her that sign-in had not finished, and the terminal kept waiting.

This is how the OAuth callback listener of the MCP Inspector's command-line client (CLI) and terminal interface (TUI) works: it acts only on the flow in progress. Three kinds of request are ignored: a callback whose `state` value belongs to another flow, a repeat callback, and a request to the wrong path. In those cases the browser gets a page saying sign-in has not finished rather than one claiming it did. The old tab's callback carried the `state` of Yuki's earlier attempt, so she should complete the sign-in opened by the current attempt.